Claude Sonnet 4, Claude Opus 4 and Claude Opus 4.1 are no longer available on the Claude API, Claude Platform on AWS, Claude Models on Google Cloud (Anthropic managed) or Microsoft Foundry.

| Model | Full ID | Retired |
|---|---|---|
| Claude Sonnet 4 | `claude-sonnet-4-20250514` | Jun 15, 2026 |
| Claude Opus 4 | `claude-opus-4-20250514` | Jun 15, 2026 |
| Claude Opus 4.1 | `claude-opus-4-1-20250805` | Aug 5, 2026 |

Amazon Bedrock and Google managed Google Cloud follow schedules of their own.